Is a carefully written system prompt enough to keep end customers within one task on Claude? For classification purposes, the answer is no. The prompt helps, yet the product must also do some enforcing: it narrows what end customers are able to send, what they are able to see, or both. Limits of that product-enforced kind are what an offering needs before it counts as non-promptable on Claude Platform.